The spreadsheet at a ferry-timetable company has a column headed "Can Claude change this code?", filled in by a script. An engineer wonders whether anything missing from the sheet can safely be ignored.

It can't. The script relies on Get Bundle Repositories in the Claude Tag API, a beta for Claude Enterprise organizations only. That read reports the repositories granted by a Bundle, which attaches to a Slack channel or workspace, but it omits four kinds of access.

Two of them can be write access: a personal account's repositories, and access through a GitHub Enterprise host that uses a port other than 443 or is set up twice. The other two can revive. Access to a disconnected GitHub organization can work and be listed again if the connection returns, and so can access to a repository that the GitHub App stopped reaching, if that repository comes back.